Every morning Tomás, who answers inbound inquiries for a payroll software firm, opens far more messages than he can reply to by hand. He doesn't want responses going out that he hasn't read, and he doesn't want them to sound like someone else wrote them.

Anthropic's business development team faced a similar rise in volume. According to Anthropic's on-demand webinar "Claude for Business Development Representatives", their inbox grew from 50 emails a day to hundreds, and they used Claude Cowork to turn it into one that drafts replies automatically. Both of Tomás's worries are addressed by how the workflow is described: the drafts come in the rep's tone and the rep's format, and they are ready for the rep's sign-off. John Albert and Taylre Duarte of Anthropic build this workflow live in the webinar.